**Uncommon languages and refusals on Claude Fable 5.1**

Code written in a lesser-known programming language is one of three situations that make Claude Fable 5.1's safety classifiers more likely to block a benign request. A block shows up as `stop_reason: "refusal"`. The recommended response is to supply context: tell the model what the language is and how it works. One way to do that is to give the model access to the language's documentation.